# Commands and Skills in the Investment Banking Plugin Compared

The Investment Banking Plugin in Anthropic's anthropics/financial-services repository has seven slash commands and nine skills. Placing them side by side by purpose shows where the two lists match and where they differ.

| Skill category | Skill | Command with the same purpose |
|---|---|---|
| Deal Materials | cim-builder | `/cim [company]` |
| Deal Materials | teaser | `/teaser [company]` |
| Deal Materials | process-letter | `/process-letter [deal]` |
| Deal Materials | buyer-list | `/buyer-list [company]` |
| Deal Materials | datapack-builder | none listed |
| Presentations | strip-profile | `/one-pager [company]` |
| Presentations | pitch-deck | none listed |
| Transaction Support | merger-model | `/merger-model [deal]` |
| Transaction Support | deal-tracker | `/deal-tracker` |

Five names are shared between a skill and a command: teaser, process-letter, buyer-list, merger-model and deal-tracker.

Two pairs use different names. Confidential Information Memorandums (CIMs) are drafted by the skill called cim-builder, while the command for that document is `/cim`. Information-dense company profiles for pitch books come from the strip-profile skill, while the command for a one-page strip profile is `/one-pager`.

Two skills have no counterpart among the seven commands. One is datapack-builder, which builds data packs from CIMs and filings. The other is pitch-deck, which fills pitch deck templates with data.

Two pairs of skills are easy to confuse. A CIM is the output of cim-builder but an input to datapack-builder. Within Presentations, strip-profile produces a company profile, whereas pitch-deck populates a deck template.